**Getting past 100 results in an Asana search**

One hundred unstable-ordered results is the most that a single Asana task search call returns, and offset pagination is not available to fetch the rest. Anthropic's asana-api skill, in the claude-tag-plugins repository, recommends manual paging with a sort and a filter on creation time:

```
sort_by=created_at
created_at.before
```

The cap and the workaround apply to the premium-only advanced search, `GET /workspaces/{workspace_gid}/tasks/search`.